Five items have to fit into 5–8 lines at the top of a binder design report: the count of designs passing the pre-stated consensus rule, the scores of the controls, the number of candidates set aside with the commonest reason, the two or three recurring developability flags, and whatever went unchecked. That opening passage is the Summary of the binder-gauntlet dossier, the markdown report defined by the binder-gauntlet skill in the anthropics/life-sciences repository.